**The Claude Code transcript viewer: opening, closing and renderers**

The transcript viewer in Claude Code shows detailed tool usage and execution, and `Ctrl+O` toggles it. Three keys exit it: `q`, `Ctrl+C` and `Esc`. All three can be rebound via `transcript:exit`. Some shortcuts inside the viewer require fullscreen rendering, while another is available only in the classic renderer. Running `/tui` with no argument shows which renderer is active.